Write-only is how Claude Managed Agents (beta) treats the secret-bearing fields of a vault credential. Five fields fall under this rule: `token`, `access_token`, `refresh_token`, `client_secret` and `secret_value`. The developer supplies their values, they are handled as sensitive, and no API response ever returns them. In the Java and PHP SDKs the multiword names are camel case, for example `accessToken` and `secretValue`.